`available_skills` is the list in which skills are presented to Claude, each with its name and description. According to the skill-creator skill in Anthropic's claude-plugins-official GitHub repository, Claude decides whether to consult a skill based on that description. The skill states this of Claude in general, without naming a model version, and explains the mechanism because understanding it helps in designing better eval queries, the prompts used to test whether a skill triggers.